**`inference_geo`: same name, two positions**

`inference_geo` names the geography that serves model requests in both the Claude Messages API and Claude Managed Agents, but the two APIs read it from different places. On the Messages API it is a top-level request parameter. In Managed Agents it is always a key of the `model` object and is never a top-level field of the agent:

```json
{
  "name": "research-agent",
  "model": {"id": "claude-opus-5-6", "inference_geo": "us"}
}
```